**Q: New to this. With the Owkin connector, can Claude tell me how many lymphocytes sit inside the tumor itself, as opposed to across the whole slide?**

It can give you their density there. Owkin's Pathology Explorer, available to Claude through the Owkin connector, has spatial organization features for three kinds of region: tumor, tumor core and tumor core stroma. The feature `density_{cell_type}_in_{region}` holds the density of a given cell type inside a given region, so lymphocyte density can be read for each of the three. The same feature exists for the other five cell types (neutrophils, plasmocytes, fibroblasts, eosinophils and cancer cells). A second feature, `area_{region}`, tells you how much area that region occupies in the slide.